**Status and capability structures**

`ZoomVideoSDKVideoStatus` in the Zoom Video SDK for Windows has two booleans, `isOn` and `hasSource`. `ZoomVideoSDKAudioStatus` has the booleans `isMuted` and `isAudioConnected`, plus `audioType` of type `ZoomVideoSDKAudioType`. `VideoSourceCapability` has `width`, `height` and `frame`, and `frame` means frames per second. The API reference in the partner-built Zoom plugin, part of Anthropic's knowledge-work-plugins repository, defines the last of these as:

```cpp
struct VideoSourceCapability {
    unsigned int width;
    unsigned int height;
    unsigned int frame;  // FPS
};
```